If a new system prompt makes an agent regress in Claude Managed Agents, new sessions can go back to the prior version during debugging. Each past version is immutable and identified by an integer, so a session can name the exact one it should run. This is pinning, done by passing an object with `type`, `id` and `version` as the `agent` parameter in place of a bare ID string. The Python call, where `agent` holds the version to keep:

```python
session = client.beta.sessions.create(
    agent={"type": "agent", "id": agent.id, "version": agent.version},
    environment_id=environment_id,
)
```